**Q: We've been building on Managed Agents, and I assumed programmatic tool calling would carry over, since it's all Claude underneath. How do I switch it on there?**

You can't switch it on, because Managed Agents doesn't offer programmatic tool calling. That feature, in which Claude writes code that calls your tools from within a code execution container, is listed as not available for Managed Agents.

The place to use it is the Messages API. A workflow that depends on Claude calling your tools from code needs to be a Messages API request, sent to a supported model such as Claude Opus 5.6 or Claude Sonnet 5.6, with the code execution tool at version `code_execution_20260120` or newer.